A contractor has been asked to make a video-rendering tool on a Model Context Protocol (MCP) server run in the background. He finds a design document with sample code that seems to do exactly this and is about to paste it into the project as a reference implementation.

The document is SEP-1686, "Tasks", created on 2025-10-20, which proposed the task primitive for call-now, fetch-later execution. Its code examples are non-normative pseudocode written against the v1 SDKs. They illustrate the idea and do not define requirements, so he should read them as a sketch only. SEP-1686 records the experimental tasks feature of the `2025-11-25` specification, and the draft specification moves tasks into the `io.modelcontextprotocol/tasks` extension (SEP-2663). For what an implementation must actually do, he should follow the current MCP specification and its changelog.